**Choosing a Zoom API host by region**

To reach a particular region of the Zoom REST API, a request uses that region's host with `/v2` added. Australia is `https://api-au.zoom.us/v2`, Canada `https://api-ca.zoom.us/v2`, the European Union `https://api-eu.zoom.us/v2` and India `https://api-in.zoom.us/v2`. Saudi Arabia is `https://api-sa.zoom.us/v2`, Singapore `https://api-sg.zoom.us/v2`, the United Kingdom `https://api-uk.zoom.us/v2` and the United States `https://api-us.zoom.us/v2`. Vanity accounts use `https://{vanity}.zoom.us/v2`, and the global default is `https://api.zoom.us/v2`. The Zoom Plugin for Claude lists these as regional base URLs in its API Architecture reference.